An open-source maintainer works with file edits accepted as they come, because reviewing each one slows her down. One day she is asked to confirm a change to her package manager's configuration file and wonders why this edit is treated differently.

The behavior came with Claude Code 2.1.160. In that version, `acceptEdits` mode began prompting before writing build-tool config files that grant code execution. The files named as examples are:

- `.npmrc`
- `.yarnrc*`
- `bunfig.toml`
- `.bazelrc`
- `.pre-commit-config.yaml`
- `.devcontainer/`

The list is not exhaustive. What these files share is that they grant code execution, and that is why Claude Code asks first even in `acceptEdits` mode. Her prompt appeared because `.npmrc` is one of them.